A market research agent works fine when its requests go to the Claude Messages API with web search switched on. The developer then adds a size check before each call, sending the identical request to `messages/count_tokens`, and every check fails with `invalid_request_error`.

The web search tool is the cause. Claude's token counting endpoint supports client tools, which the developer defines, and exactly one server tool, the advisor tool. All other server tools, such as web search, web fetch, code execution and tool search, produce an `invalid_request_error` at this endpoint even though the Messages API accepts them. The request itself is valid for message creation, so the agent's main call needs no repair. For requests that carry these server tools, the developer skips the advance count and reads the tokens used from the `usage` object in the Messages API response.